**Automatic citations for `search_result` blocks**

Automatic citation means that a supported model such as `claude-opus-5-6` attaches references whenever its answer uses information from `search_result` blocks, the content blocks holding your retrieved text. In the Claude Messages API this works identically for blocks in a user message and blocks returned from a tool call. Citations are off by default, so set this on every result; all results in a request must share the setting:

```json
"citations": {"enabled": true}
```

A prompt that asks for only JSON might produce few citations or none.